**What stops a stranger with a valid token from our identity provider getting into our self-hosted Claude Managed Agents server?**

If the provider uses one `issuer_url` for all its customers, as Google and GitHub Actions do, only your `roles` entries stop them. People outside your organization can get valid tokens from such a provider.

Review this when you upgrade from 0.17.0 or earlier. The new release refuses to start with some unsafe entries, but it doesn't detect them all, so a server that starts cleanly can still have an entry that lets outsiders in. Change the provider's issuer entry to follow the rules for providers that other organizations share, whether or not the new release complains.